**`client.beta.agents.update` (Claude Managed Agents, Python SDK)**

`client.beta.agents.update` changes an agent's system prompt. It takes the agent ID, the agent's current version and the new prompt text.

```python
agent = client.beta.agents.update(AGENT_ID, version=agent.version, system=V2_SYSTEM)
print(f"agent {AGENT_ID} now at v{agent.version}")
```

`AGENT_ID` is the agent's `id`, `agent` is the object returned by the earlier create or update call, and `V2_SYSTEM` holds the new prompt. The returned agent carries the new version number, so updating v1 yields v2. Callers that pass only the bare agent ID when creating sessions start using the new prompt on their next session.